The `BM25Index` Python class in the Claude Academy course "Claude with Amazon Bedrock" provides BM25 (Best Match 25) lexical search through an API similar to that of the course's vector store for semantic search. It has an `add_document()` method and a `search()` method. This consistency makes it easy to use both systems together in a RAG (retrieval-augmented generation) pipeline.

```python
store = BM25Index()

for chunk in chunks:
    store.add_document({"content": chunk})

results = store.search("What happened with INC-2023-Q4-011?", 3)
```